Choosing where an Auto mode rule belongs in Claude Desktop on 3P (third-party mode) starts with its purpose. An action to block even if the user requests it belongs in `hard_deny`. One to block only when the user did not ask for it belongs in `soft_deny`, and an exception to such a soft rule goes in `allow`. A host, repository or service that Auto mode should trust is named in `environment`. All four are arrays of strings inside one managed-configuration object, `autoModeRules`, which exists since version 6.28899.2.